Someone on call for a Claude Managed Agents (beta) self-hosted environment can do two things with its work queue, the queue that workers poll for work. Inspecting the queue is the `stats` operation, and ending a single work item is the `stop` operation.

| Operation | SDK (`client.beta.environments.work.*`) | REST | CLI |
|---|---|---|---|
| Inspect | `stats(environment_id)` | `GET /v1/environments/{id}/work/stats` | `ant beta:environments:work stats` |
| End one item | `stop(work_id, environment_id=)` | `POST /v1/environments/{id}/work/{work_id}/stop` | `ant beta:environments:work stop` |

As control-plane calls, they take `x-api-key`. Make them from a machine that does not run the worker, so that agent tool calls never see that organization-scoped key.